`.model()`, `.max_tokens()`, `.messages()` and `.system()` are among the methods on the builder returned by `MessageCreateParams::builder()` in the Anthropic Rust SDK (beta). Each Claude API request parameter has a matching method, and `.build()` closes the chain:

```rust
let params = MessageCreateParams::builder()
    .model(Model::ClaudeOpus5_6)
    .max_tokens(1024)
    .messages([MessageParam::user("Hello, Claude")])
    .system("Be brief.")
    .build();
```

Omit a parameter that is required, and the Rust code does not compile.